A streaming response from a self-hosted LLM gateway can stay alive with keep-alive pings while no model output arrives. Administrators of Claude Desktop on third-party (3P) can choose how much additional time, in seconds, the app allows for output in that situation. The setting for this is **Stream idle timeout**, whose key is `inferenceStreamIdleTimeoutSec` (version 1.44121.1 and later). Only deployments that use a gateway as the inference provider are covered by it.